Issuing an X.509 certificate to every AI agent, requiring that a certificate be presented on all service connections, and managing the certificate lifecycle, rotation and revocation included, together make up certificate-based authentication with full lifecycle management. In Anthropic's "Zero Trust for AI Agents," this is the agent identity verification capability assigned to the Enterprise tier, which sits between the Foundation and Advanced tiers.